With AWS credentials (an access key ID, a secret access key and a session token), a SigV4-signed `DELETE` takes a workspace off a telemetry destination's list:

```bash
curl https://aws-external-anthropic.$AWS_REGION.api.aws/v1/organizations/telemetry_destinations/$DESTINATION_ID/workspaces/$WORKSPACE_ID \
    -X DELETE \
    -H 'anthropic-version: 2026-10-21' \
    --aws-sigv4 "aws:amz:$AWS_REGION:aws-external-anthropic" \
    --user "$AWS_ACCESS_KEY_ID:$AWS_SECRET_ACCESS_KEY" \
    -H "x-amz-security-token: $AWS_SESSION_TOKEN" \
    -H "anthropic-workspace-id: $ANTHROPIC_AWS_WORKSPACE_ID"
```

The workspace being removed is the one in the URL path, while `$ANTHROPIC_AWS_WORKSPACE_ID` is sent separately as a header. This is how Claude Platform on AWS calls the beta Remove a Telemetry Destination Workspace endpoint.